`schedule.expression` and `schedule.timezone` set when a Claude Managed Agents scheduled deployment (beta) starts its agent sessions. The expression follows standard POSIX cron, with fields in the order `minute hour day-of-month month day-of-week`. The timezone is an IANA identifier such as `"America/Los_Angeles"`. Passed to `client.beta.deployments.create` in the Python SDK, the argument looks like this:

```python
schedule={
    "type": "cron",
    "expression": "0 20 * * 5",
    "timezone": "America/New_York",
},
```